**Worked Example: A Recurring Revenue Report with Motley AI**

An analyst at a hypothetical company prepares a revenue report that colleagues consult repeatedly. She adds Motley AI, a plugin from the Claude marketplace. The plugin is for querying business data through a semantic layer of shared metric definitions and for building dashboards, reports and automations from live data. A report is one of those three outputs, so her task fits.

**First, the context.** Her company has a settled meaning for revenue. Motley lets her save business context once, so she records it at the start. Analyses that come later reuse the same definitions, and she does not have to restate them for each one.

**Second, the document.** She builds the report as a Motley document. Such documents can hold three kinds of content, and she uses all of them: text to introduce the figures, a table of revenue and a chart of the same metric. The document runs on live data and stays up to date.

**Third, a colleague's question.** The person who maintains the database asks what Motley touches. The analyst gives the answer found in Motley's listing, which has two parts. Motley reads only the data sources that their organization has connected. It also does not change the data in their databases.

At the end she has saved context that later analyses can draw on and a live document with text, a table and a chart.